An IT administrator at a logistics firm, Sun-hee, wants dispatchers to let Claude work inside their everyday Chrome browser. She allowed it in the organization's settings yesterday, but this morning several dispatchers say that nothing has appeared in their browsers.

Sun-hee is setting up Claude in Chrome, the extension through which Claude can use a person's own Chrome browser, including in Claude Cowork. For a Team or Enterprise organization, it is controlled from Organization settings > Claude in Chrome (claude.ai/admin-settings/browser-extension). That setting is only one half of the job, because users' browsers still need the extension deployed or installed. Sun-hee can deploy the extension to the dispatchers' browsers or have it installed on each one. This control is on a different page from the Claude Desktop app's built-in browser, which is managed under Organization settings > Capabilities.